# Decision guide: is this a case for sourcing around a supplier?

These questions follow the logic of `supplier-escape-to-alternate-source`, a skill in Anthropic's Claude for Manufacturing plugin.

**Does the request match the skill's purpose?** The skill is built for someone asking to source around a supplier who caused a defect. Typical phrasings are "a supplier caused this, find us an alternate," "supplier escape to alternate source" and "run the supplier escape chain."

**How do the failures group?** In step 2, the `root-cause-capa` skill establishes root cause against the supplier rather than the process. The signal it looks for is lot clustering. Failures that group by material lot point toward the supplier, as opposed to failures that group by shift, operator or machine.

**Who owns the determination?** Saying that a named vendor caused a defect is a commercially significant claim, and it also launches a search for an alternate source. Gate 1, placed after step 2, therefore demands a named human owner before the determination acts.

**Has the corrective action been recorded?** Step 3 captures it as an 8D report, in which D7 deals with the change at system level.

**How exposed is production?** According to the skill, a part with exactly one qualified supplier halts production when that supplier has a quality problem. An alternate source works as insurance against this. Expectations should stay realistic, since qualifying an alternate takes weeks to months and the chain does nothing to shorten that period. Starting early is where the skill locates the value.